To turn on Smart Summary (Zoom's AI-generated meeting summaries) where it is supported but disabled, a Zoom Meeting SDK for Windows app calls `EnableSmartSummary()` on an `IMeetingEnableSmartSummaryHandler*`. The direct call applies when the handler's `IsForRequest()` is false. If it is true, the example in the Zoom plugin from Anthropic's knowledge-work-plugins repository reads that as another user's request and leaves the decision to the host.

```cpp
if (handler->IsForRequest()) {
    // Host should decide whether to enable
} else {
    // Current user can enable directly
    handler->EnableSmartSummary();
}
```

The app receives this handler as the argument of `onSmartSummaryStateSupportedButDisabled`.